**Any 1.36 release of GKE should be fine for `cma-sandboxes` since 1.35 is, right?**

Not every one. On Google Kubernetes Engine (GKE), this Claude Managed Agents (beta) Helm chart supports 1.35, and within 1.36 it supports 1.36.3-gke.1767000 and later 1.36 versions, so earlier 1.36 builds fall outside the list. Version changes need care as well: sandboxes can fail after GKE automatically moves the cluster to the next minor version. Configure a maintenance exclusion that blocks minor version upgrades before you install. The exclusion is temporary, and it can't run past the end of support for the cluster's minor version. Upgrade the cluster yourself before it expires, following "Upgrading a GKE cluster" in the chart's install guide.